Reasoning blocks are one of two kinds of thinking block in the Claude Messages API, the other being progress update blocks. Their content follows `thinking.display`:

- `"summarized"` fills them with summary text.
- `"omitted"` leaves them empty.
- `"updates"` leaves them empty too (beta header `thinking-display-updates-2026-08-18`).
- `"titles"` gives zero or more thinking titles, provided the response is streamed (beta header `thinking-display-titles-2026-12-01`).